# Briefing: The Reasoning Behind the Small Business Plugin's Authoring Rules

The skill authoring reference used by the build-agent skill in Anthropic's Small Business plugin asks authors to explain their reasoning, and it often attaches reasons to its own rules.

**Why instructions carry reasons.** According to the reference, a skill that says "always check X" is followed literally and breaks on the edge case. A skill that says "check X, because Y happens otherwise" is handled sensibly when circumstances shift slightly.

**Why skills should fire readily.** A skill's description determines when it triggers, and the reference favors over-triggering because the two errors have unequal costs. Firing needlessly costs a sentence. Staying silent when needed costs the owner an afternoon, and the owner then decides the whole thing doesn't work.

**Why numbers are never invented.** Owners forward skill outputs to banks and accountants, so absent data is reported as missing and identified by name. Three further rules are inherited by every built skill:

- Use the owner's vocabulary, not accounting or marketing register.
- Give one preferred path and an escape hatch rather than three options.
- Identify the exact record, because "some discrepancies" is unusable while "USD 412 on the Continental file, line 34" is actionable.

**Where the owner is asked first.** Approval gates, the pauses where a skill asks permission, belong on five kinds of action. These are sending (email, message, invoice, anything a third party sees), spending (orders, payments, ad budget), publishing (posts, listings, public content), deleting or overwriting anything unrecoverable, and committing to dates, prices or scope. Reading, computing, drafting and creating internal files proceed without a gate.